A cloud recording in the Zoom Video SDK for Web can be put on hold and later continued, using calls separate from the ones that start and stop it. After getting the recording client, the app awaits one method to pause and another to carry on:

```javascript
const recordingClient = client.getRecordingClient();
await recordingClient.pauseCloudRecording();
await recordingClient.resumeCloudRecording();
```

The Zoom plugin's cloud recording guide shows these two methods, `pauseCloudRecording()` and `resumeCloudRecording()`, among its basic operations.